# Availability, schedules and scheduled events compared

In the Zoom Scheduler API, as inventoried by the Zoom plugin's reference file `references/scheduler.md` (in the repository anthropics/knowledge-work-plugins), three tags, or groups of operations, hold five operations each: availability, schedules and scheduled events. The table sets their operation IDs, the names given to individual operations, side by side.

| Request | availability | schedules | scheduled events |
|---|---|---|---|
| Collection path | `/scheduler/availability` | `/scheduler/schedules` | `/scheduler/events` |
| GET on collection | `list_availability` | `list_schedules` | `list_scheduled_events` |
| POST on collection | `insert_availability` | `insert_schedule` | none listed |
| Item path | `/scheduler/availability/{availabilityId}` | `/scheduler/schedules/{scheduleId}` | `/scheduler/events/{eventId}` |
| GET on item | `get_availability` | `get_schedule` | `get_scheduled_events` |
| PATCH on item | `patch_availability` | `patch_schedule` | `patch_scheduled_events` |
| DELETE on item | `delete_availability` | `delete_schedules` | `delete_scheduled_events` |

Availability and schedules have the same shape. Each has a list and an insert operation on the collection path, and each has get, patch and delete operations on the path of a single item.

Scheduled events differ in two ways. The Zoom plugin's inventory lists no POST operation for them. Their fifth operation reaches one level deeper: GET `/scheduler/events/{eventId}/attendees/{attendeeId}`, with the operation ID `get_scheduled_event_attendee`.

The naming is not uniform across the three tags. All five availability IDs end in `availability`. The schedules tag mixes forms, with the plural in `list_schedules` and `delete_schedules` and the singular in `insert_schedule`, `get_schedule` and `patch_schedule`. The scheduled events tag keeps the plural even on the single-item path, as in `get_scheduled_events`, and uses the singular `scheduled_event` only in the attendee operation's ID.